**I've got my reviewer prompt done. What should the prompt for the side that writes the code look like?**

In the Claude Cookbook's evaluator-optimizer recipe (December 2024), that side is the generator: the LLM call that produces answers for a second call to evaluate. Its example prompt tells the model to complete the task given in `<user input>` and, if there is feedback from previous generations, to reflect on it to improve the solution. It then asks for a concise answer in two tags:

```
<thoughts>
[Your understanding of the task and feedback and how you plan to improve]
</thoughts>

<response>
[Your code implementation here]
</response>
```

The `<thoughts>` tag holds the model's understanding and its improvement plan, while `<response>` holds the code itself.